**Q: Searching raw Datadog RUM events works for me, but what else does the API offer for RUM? I want aggregates.**

Aggregation has its own endpoint, `POST /api/v2/rum/analytics/aggregate`. The Datadog REST API reference in the `datadog-api` skill of Anthropic's claude-tag-plugins repository says it aggregates RUM events and uses the same shape as log aggregation. RUM events here are sessions, views, actions, errors and resources.

Two other RUM endpoints appear in the reference besides search. `GET /api/v2/rum/applications` lists RUM applications, and `/api/v2/rum/config/metrics` accepts `GET` and `POST` for custom RUM-based metrics.

```
POST     /api/v2/rum/analytics/aggregate
GET      /api/v2/rum/applications
GET/POST /api/v2/rum/config/metrics
```